An events company already has an app that captures live content from team meetings, and its lead developer has been asked to extend it to the webinars the company hosts. He wants to know whether the permissions need to change. They do. The app is a Zoom General App using Realtime Media Streams (RTMS), and the `zoom-rtms` skill in the partner-built Zoom plugin lists four additional scopes (permissions) for webinars:

- `webinar:read:webinar_audio`
- `webinar:read:webinar_video`
- `webinar:read:webinar_transcript`
- `webinar:read:webinar_chat`

The skill marks each of these "if using webinars", so a meetings-only app does not need them, which explains why his app never had them. He adds them through Scopes -> Add Scopes by searching "rtms". They sit alongside the four meeting scopes, such as `meeting:read:meeting_audio`, and the app also subscribes to `webinar.rtms_started` and `webinar.rtms_stopped`.